To react to Zoom events and to call Zoom's API from one server, two names matter. Handlers for events are registered through the first (shortcuts are an alternative), while API calls go through the second:

```text
webEventConsumer.event(...)
client.endpoints.*
```

According to the `rivet-sdk` skill in the partner-built Zoom plugin for Claude, this is how a server built on Zoom Rivet, a JavaScript and TypeScript framework, works once its clients have been instantiated.